**Debugging a stalled subagent in a multiagent session**

When one subagent in a multiagent Claude Managed Agents session seems stuck, two lines of evidence help. The first is communication: a message leaving a thread names its destination in `to_session_thread_id` on `agent.thread_message_sent`, and an arriving one names its origin in `from_session_thread_id` on `agent.thread_message_received`. The second is the thread's state, reported by the `session.thread_status_` events ending in `running`, `idle`, `rescheduled` or `terminated`. If the thread went idle, `stop_reason` on `session.thread_status_idle` says why.